`xhigh` effort brought Claude Opus 5.5 level with Claude Fable 5.2 on 463 problems of Anthropic's SWE-bench Pro subset, whose scores are not comparable to the public leaderboard. Opus 5.5 at `xhigh` solved 96.5% for $0.75 USD per solved task, a little over half the $1.39 USD that Fable 5.2 at `high` cost for 96.3%. At lower settings, Opus 5.5 solved 95.5% for $0.30 USD at `high` and 93.1% for $0.22 USD at its default, `medium`.